**What kinds of content mid-conversation system messages carry**

Mid-conversation system messages in the Claude Messages API, which are `role: "system"` entries within `messages`, suit two kinds of content besides new rules. The first is per-turn context that needs system-level weight yet shifts too often for the cached prefix: a freshness note, a session deadline, a change in tool availability. The second is state that the application itself detects, for example files modified on disk, an auto-approve setting toggled by the user, or a remaining token budget that has dropped under a threshold. The feature is stable on supported models such as `claude-sonnet-5-5` and `claude-opus-5-6`.